An engineer inherits a Windows kiosk application that joins Zoom meetings. He follows a troubleshooting guide line by line, yet what it describes doesn't quite match his project. He begins to wonder whether the guide and his copy of Zoom's library come from the same release.

The question is a sound one. The guide is the Windows Meeting SDK "Common Issues & Troubleshooting Checklist" from the partner-built Zoom plugin in the GitHub repository anthropics/knowledge-work-plugins, and it advises verifying the SDK version when a problem persists. Its stated reason is that "Different versions have different requirements."

The checklist also records its own baseline: it is based on Zoom Windows Meeting SDK v6.7.2.26830. The engineer should find out which SDK version his project uses and compare it with that number, since a different version may have requirements other than those the checklist describes.